Amara's script logs which model each Claude Code session uses. It works when she opens a session, but one day it crashes with a missing-key error right after she runs `/clear`.

Her script is a `SessionStart` hook, a handler that Claude Code runs when a session starts or resumes and feeds with JSON input. The `model` field in that input is the active model identifier, for example `"claude-opus-5"`. The field is optional. Claude Code can omit it, for example after `/clear` or when a session is restored through conversation recovery. Input after `/clear` can therefore contain these fields and no `model`:

```json
{
  "hook_event_name": "SessionStart",
  "source": "clear"
}
```

The fix is to check that `model` is present before reading it, and to log a placeholder of her own when it is missing.